Kwame develops on an Apple Silicon Mac, but the lab's analysis servers run x64 Linux. He wants to build a single-file version of his TypeScript Agent SDK tool on the Mac with `bun build --compile` and copy it to the servers. His code currently imports the Mac binary from `@anthropic-ai/claude-agent-sdk-darwin-arm64/claude`.

That import has to change. Each compiled executable embeds the Claude Code binary for one platform only, so the platform package in the import must match the `--target` of the build. To cross-compile, Kwame first installs the package that doesn't match his own machine:

```bash
npm install @anthropic-ai/claude-agent-sdk-linux-x64 --force
```

He then points the file-asset import at the `@anthropic-ai/claude-agent-sdk-linux-x64` package for the Linux build. The rest stays as it was: `extractFromBunfs()` extracts the embedded binary at startup, and its path goes to the `pathToClaudeCodeExecutable` option. A Mac release remains a separate build with the Mac package.